The `agent` field of a `SessionThread` in Claude Managed Agents (beta) takes one of three forms. Normally it is a resolved snapshot of the agent config: `id`, `name`, `model`, `system`, `tools`, `skills`, `mcp_servers` and `version`. Threads of an advisor, which the agent consults mid-turn, carry only `{"type": "advisor", "model": ...}`. Agents defined by a workflow or by the coordinator get the `inline` form: the session agent's config without `id`, `version` or `multiagent`, and with its own `name`, `description` and `system`.